**Q: Checking my memory of Zoom's web Meeting SDK in Client View: passing a user ID of 0 to the chat call sends the message to everybody, right? And how do I mute people?**

That's right. In Client View, the full-page integration of the Zoom Meeting SDK for Web, `userId: 0` in `ZoomMtg.sendChat` means everyone. The zoom-meeting-sdk-web skill in the partner-built Zoom plugin gives these examples:

```javascript
ZoomMtg.sendChat({ message: 'Hello!', userId: 0 }); // 0 = everyone

ZoomMtg.mute({ userId, mute: true });
ZoomMtg.muteAll({ muteAll: true });
```

Muting uses two separate methods. `ZoomMtg.mute` takes a `userId` and a `mute` flag to target one participant, while `ZoomMtg.muteAll` takes a single `muteAll` flag and no user ID.